**`reach` on a plugin version**

`reach` belongs to each plugin version in the Plugins API, which is available to Claude Enterprise organizations only. It gives a one-word summary of how far the version extends, both on members' machines and past them. Three words are possible: `remote`, `privileged` and `contained`. The field can also be `null`, which marks the version as unclassified and is not a fourth level of reach.